The Zoom Meeting Participants Report, as shown in the example response of the partner-built Zoom plugin's REST API Reports reference (anthropics/knowledge-work-plugins), returns a `participants` array. Every entry has the fields `id`, `name`, `user_email`, `join_time`, `leave_time` and `duration`. All values here are sample data.

```json
{
  "participants": [
    {
      "id": "user_id",
      "name": "User Name",
      "user_email": "user@example.com",
      "join_time": "2024-01-15T10:00:00Z",
      "leave_time": "2024-01-15T11:00:00Z",
      "duration": 3600
    }
  ]
}
```